**Does `instructions` only affect the final formatting of a dream's output?**

Its reach is wider than that. In a Claude Managed Agents dream (research preview on the Claude API), the optional `instructions` field, named `Instructions` in C# and Go, is applied throughout the dreaming pipeline that turns a memory store and session transcripts into a new store. It influences what gets read closely, what gets merged or dropped, and how the output store is structured.

Write it as high-level synthesis guidance. Three kinds fit well:

- a focus area, such as "focus on coding-style preferences",
- content to preserve unchanged, such as "keep the glossary entries as they are",
- an output convention for the whole store, such as "group entries by project".

Directives aimed at specific lines generally produce no change.